With a sprained wrist, paralegal Owen wants to stop typing. Sometimes he only needs his words entered as a prompt, and at other times he wants to lean back and hear Claude answer.

Those are two separate features. Dictation turns his speech into text, so he enters a prompt by saying it. Voice mode is a complete two-way conversation in which he talks to Claude and Claude talks back. Dictation covers Owen's first need, and voice mode covers the second.

Voice mode is in beta on all plans across Claude Mobile, Claude Desktop and the web. In the mobile app, he starts it with the sound wave symbol beside the microphone icon in the text input field. Claude Cowork and Claude Code offer dictation but not voice mode.